Redacta's listing on the Claude marketplace makes three claims about how the plugin handles data. All processing happens locally in the server process, the plugin makes no network calls, and it stores nothing. The listing sums this up by describing Redacta, which pseudonymises patient identifiers and personal data in text, as on-device, with nothing leaving the user's machine.